**Price of a standard seat on Claude Team?**

As of Anthropic's January 28, 2026 update to the Claude Team plan, a standard seat cost $20 per month with the annual discount, or $25 per month when billed monthly. The annual rate was therefore $5 per month less for each seat. Standard seats are one of the two seat types on the Team plan; the other, the premium seat, costs more and includes five times the usage. Anthropic presented these figures as lowered prices and said they were available from the day of the announcement.